**How does the Claude API store a message thread?**

*I've built chat backends for years, and "the server remembers your conversation" usually means rows in a database. Is that what happens when I set `thread` on a Messages request? And what exactly is kept?*

Nothing goes to durable storage. With message threads (beta, header `message-threads-2026-08-12`), the API holds the thread's contents in memory and encrypts them under a server-managed key. Those contents are the conversation, the system prompt and the tools, which is what lets a continue request send only new messages and omit `system` and `tools`. The thread also holds a fingerprint of its fixed fields for checking later requests. Files are held by reference, so keep every file the conversation uses available while you use the thread.